Before her team adopts a connector between its AI agents and its cloud services, a software architect named Mei-Lin asks a standard question: does it follow a published standard that she can read for herself?

For the Azure MCP Server, a plugin in the Claude marketplace on claude.com, the listing answers directly. It says that the server implements the MCP specification, where MCP stands for Model Context Protocol, and it links to that specification at https://modelcontextprotocol.io. The stated purpose, in the listing's words, is "to create a seamless connection between AI agents and Azure services."

Mei-Lin can open modelcontextprotocol.io to study the specification that the Azure MCP Server implements. In her review notes, she records the word "seamless" as the listing's own description of the connection.